"Promptable" is a term used in Enterprise Frontier Safeguards (EFS), the Anthropic feature that sends Claude safety data to a bucket held by a company or its customer. An offering is promptable when its end users can send open-ended prompts and get open-ended output. The label matters to a company that offers EFS to its customers, which is in beta, because it affects which of those customers must be eligible for EFS.